**Q: I assumed $200,000 a month was the hard ceiling for every Claude API customer. Is there really nothing above that?**

The $200,000 USD figure is the monthly spend cap for the Scale tier, and it doesn't bind everyone. Organizations on the Claude API's Custom tier have no monthly spend cap at all. Their limits are arranged with their account team.

Be careful when reading the label, though. On Claude Platform on AWS and Claude Models on Google Cloud (Anthropic managed), the Claude Console displays **Custom tier** for every organization, whatever its actual usage tier. On those two platforms, seeing that label doesn't establish that you are uncapped, since the Start, Build and Scale caps apply there too.